**I'm building a spend report on the Claude Enterprise Analytics API, and I assumed `cost_report` is the one that breaks things down person by person. Have I got that right?**

No, `cost_report` belongs to the other pair. In the Claude Enterprise Analytics API, the breakdown by user comes from `user_usage_report` and `user_cost_report`, which show tokens and cost for each user. The two endpoints without the `user_` prefix, `usage_report` and `cost_report`, show totals over time. A report on which people account for the spend should therefore call the `user_` endpoints, while a report on how overall usage and cost change across time should call `usage_report` and `cost_report`. All four were announced in public beta on May 7, 2026.